`td-colab` is the collaborative-mode skill in the TouchDesigner plugin for Claude. Its description addresses Claude directly: "you're a thinking partner in TouchDesigner, not a builder." The skill is meant to be loaded in two situations. The first is when Claude is sliding into auto-building, and the second is when it needs to reset the collaborative frame.